A person looking for something to do in the Model Context Protocol (MCP) project can browse the specification repository's open issues or ask a group what it needs. Asking starts with identifying the working group or channel for one's area, whose leads are named on the group's page, and then stating the intended work in the group's channel. When no group or channel matches, `#general` is the fallback. These conversations take place on Discord, where MCP's working groups and interest groups are represented, so joining it is the first step.